A `read_page` call in Claude Platform's browser use tool, made for instance with the input `{"filter": "interactive"}`, is answered with text that attaches a reference to every element. The application's result might read:

```text
link "Documentation" [ref_1]
link "Getting started" [ref_2]
textbox "Search docs" [ref_3]
button "Search" [ref_4]
```

A supported model such as `claude-opus-5-6` can then act on a reference directly. Clicking `ref_2` opens the getting-started page, and no screenshot is needed beforehand to find where the link is.